**Just installed the Leadfeeder plugin in Claude. First thing to type?**

Type "Set up my Leadfeeder brief". The Leadfeeder plugin's listing on the Claude marketplace tells new users to enter that phrase first, and it runs a 30-second readiness check. The check belongs to the plugin's Getting Started skill. Installing the plugin and signing in with your own Leadfeeder account come before it. Once the readiness check has run, you can describe what you want, such as a brief on today's website visitors or research on a company that visited, and Claude picks the skill that suits the request.